**List Deployment Runs (Claude API beta)**

List Deployment Runs is an endpoint in the beta portion of the Claude API. It is called with the HTTP method GET on the path `/v1/deployment_runs`, and its job is to list deployment runs. The path is the bare collection path, with no run identifier in it.

```
GET /v1/deployment_runs
```

It appears in the Deployment Runs reference on platform.claude.com next to a companion endpoint, Get Deployment Run, which retrieves one run by its ID.